`created_at.gte: Input should have timezone info` is the 400 message that the Claude Platform Compliance API local session list, `GET /v1/compliance/apps/sessions/local`, returns for a timestamp lacking a UTC offset. Local sessions are those that run on users' machines. The fix is to send the value in RFC 3339 format with an explicit offset, which is the format to use for Compliance API timestamps. Either of these forms works:

```text
2024-03-01T00:00:00Z
2024-03-01T00:00:00+00:00
```